**`api_key_creation_enabled`**

The update type `api_key_creation_enabled` belongs to the `ClaudeOrganizationSettingsUpdated` activity that the Claude API returns from `GET /v1/compliance/activities`. An entry with this `type` in the activity's `updates` array, an `APIKeyCreationEnabled` object, records a change to the organization setting that allows members to create new API keys. Its `current_value` and `previous_value` give the setting after and before the change, each as an optional boolean or null.

```json
{
  "type": "api_key_creation_enabled",
  "current_value": false,
  "previous_value": true
}
```